Claude Code is designed as a command-line interface (CLI), and Classmethod, a Japanese cloud integrator, found it easy to take up. "It has a low learning curve as a CLI tool," the company said, and it also noted seamless integration with existing development environments. Anthropic's customer story calls the learning curve virtually zero for developers who are already comfortable with terminal workflows.